**Q: I've used m5-onboard before, and I seem to remember running `detect.py --identify` to pick the board model. That flag exists, right?**

No, the m5-onboard skill in Anthropic's cwc-makers plugin has no separate `detect.py --identify` flag. Identification happens inside `detect.py` alongside port discovery. The script reads the factory-test partition signature and/or scans the I2C bus once the UIFlow firmware is installed. It cross-references the result against `references/hardware_signatures.md` to suggest a firmware variant, such as Basic-16MB, Core2, CoreS3 or Cardputer-Adv.

That output is a suggestion. The choice that a user makes goes through the orchestrator's `onboard.py --variant` option, which defaults to `--variant cardputer-adv`.